Two repositories at a moving company both run the estimate-writing agent. One is a standalone process; the other sits inside the server that receives webhooks. The developer wonders whether a single piece of shutdown code can be pasted into both.

It can't, because the right place to cancel differs. Both use the SDK's `EnvironmentWorker`, the self-hosted worker for Claude Managed Agents (beta), and `EnvironmentWorker` installs no signal handlers. Your code has to cancel it.

- **Worker as its own process:** cancel it from a signal handler, so that SIGTERM and SIGINT both trigger the cancel.
- **Worker inside a webhook server:** cancel it from the server's own shutdown hook. The worker must not take over the server's signals.

Once canceled, the worker shuts down its running session before exiting. A process that is killed instead runs no teardown.